`context.callAgent` is the method that a listener (an event-driven TypeScript script) in the Claude Agent SDK email agent demo uses to get typed structured output from Claude. It takes an object with `prompt`, `schema` and `model`, and its type parameter types the result. In the Meeting Request Extractor example the call has the form `await context.callAgent<MeetingDetails>({ prompt, schema, model })`, where the `MeetingDetails` interface mirrors the JSON Schema passed in `schema`.

```typescript
interface MeetingDetails {
  isMeetingRequest: boolean;
  title?: string;
  date?: string;
  time?: string;
  duration?: string;
  location?: string;
  attendees?: string[];
  agenda?: string;
}
```